A coding agent that has to work on its own for hours, a refactor that spans a large codebase, a difficult systems engineering job, a vision-heavy pipeline and a computer use task all fall within the typical uses of one model. That model is Claude Opus 5.6, which is designed for knowledge work and extended agentic coding. A developer unsure which Claude model to try first can start with it for most workloads, requesting `claude-opus-5-6` on the Claude API.